# Worked Example: A Reporting Check with the Lumonic Plugin

Suppose an analyst wants to know where portfolio reporting stands and would like the underlying figures in a table. The analyst has added Lumonic, a Claude marketplace plugin that links Claude to permission-aware portfolio monitoring and reporting data.

**The boundary.** Whatever the analyst asks, the answer can draw only on Lumonic workspaces and data available to the authenticated user. A workspace that the analyst cannot access is also out of Claude's reach.

**The status question.** The analyst asks Claude how reporting stands. Lumonic supplies three tools whose names start with reporting: `reporting_entity_status`, `reporting_period_summary`, and `reporting_reminder_targets`.

**The people question.** Next the analyst asks who is on the relevant team. The plugin's two team tools are `users_list_cluster_team` and `users_list_entity_team`, one named for a cluster and the other for an entity.

**The table.** Asked to lay the portfolio data out in rows and columns, Claude has two table-view tools from Lumonic, `views_table_query_guide` and `views_render_table`.

**The spreadsheet.** Finally the analyst wants to continue the work in Excel. The plugin's Excel tools are `excel_functions_list` and `excel_formulas_validate`.

Across these four requests, the example touches nine Lumonic tools: three for reporting, two for teams, two for table views, and two for Excel.